Raw counts are what scVI integration of single-cell data works from. When a combined dataset has been normalized, the counts are recovered from `.raw` and then copied into a `counts` layer:

```python
if hasattr(adata, 'raw') and adata.raw is not None:
    adata = adata.raw.to_adata()
adata.layers["counts"] = adata.X.copy()
```

Before that, each file is read with scanpy's `sc.read_h5ad`, given a batch annotation in `obs["batch"]`, and merged with `sc.concat([adata1, adata2], label="batch")`. These operations make up the data preparation step in `scrna_integration.md`, a reference in the scvi-tools skill of the bio-research plugin.